**Q: We want to break down model usage per agent and per person on our self-hosted Claude Managed Agents server. Can outgoing model calls carry that information?**

Yes, through `inference.headers`, the file-only map of headers added to every model call. In place of a fixed value, write `{ from: <source> }`. The header names here are examples:

```yaml
inference:
  headers:
    x-agent: { from: agent_id }
    x-session: { from: session_id }
```

Available sources include `request_id` (the model call's ID), `session_id` (the session's ID), `agent_id`, `environment_id` (the ID of the session's environment), `creator_subject`, and `creator_issuer`. The last two describe who created the session and are meant for metering at your own model gateway. Note that `agent_id` always identifies the session's agent, even when a subagent makes the call.